A clinic profile has to exist before it can be adjusted. In Anthropic's legal-clinic plugin (repository anthropics/claude-for-legal), the profile is the config file `~/.claude/plugins/config/claude-for-legal/legal-clinic/CLAUDE.md`. A missing file, or one in which `[PLACEHOLDER]` values remain, means setup has not been run, and Claude is told to send the user to the setup skill, `/legal-clinic:cold-start-interview`, before anything else. This check is the first step of `/legal-clinic:customize`, the skill for changing a profile that is already in place.